A team rolling out one promptable and one non-promptable offering wonders how many projects to set aside for its customers. A single separate project is enough, because the two kinds of Enterprise Frontier Safeguards (EFS) offering can share it. The team serves its end customers, meaning its own customers, from there rather than from an external organization. That project-based setup is the one for Claude Models on Google Cloud (Google managed).